# After an import: where the remaining setup happens in Claude Desktop on 3P

An import adds an export file's contents to Claude Desktop on third-party (3P) on a new device, and it leaves the user some setup. Part of that setup takes place inside the app, and part takes place in a file while the app is closed.

Inside the app, the user turns on what the import left off. Plugins and skills are listed at **Plugins > Your plugins > Show all**, with the turned-off ones under **Not active**, and a plugin may need its keys or settings entered. Scheduled tasks are split by tab. Those in the Claude tab are under **Scheduled** there, and any folders or files they used must be chosen again. Code scheduled tasks are under **Scheduled** in the **Code** tab. A task should be turned off on the old device first, or it runs on both.

The config file is where local MCP servers are finished. An export empties the values of their environment variables. Until those values are entered, a server might not work, or it might run without a limit that a variable had set. The old device still has the values in the same file.

**Edit config** on the **Settings > Developer** page locates the file. When Settings has no **Developer** page, the route is **Settings > Desktop app**, then **Manage** next to **Extensions**, then **Edit config** under **Local MCP servers**. The user quits Claude Desktop before editing, because an open app can overwrite the changes. After entering values or changing paths in a text editor and saving, the user opens the app again.